Pre-close is the first stage of the checklist in the `close-management` skill from Anthropic's finance plugin, and it covers the last 2-3 business days of the month. It has seven tasks: send the close calendar and deadline reminders to all contributors; confirm cut-off procedures with accounts payable (AP), accounts receivable (AR), payroll and treasury; verify that the ERP, payroll and banking sub-systems are processing normally; complete a preliminary bank reconciliation of all but last-day activity; review open purchase orders for potential accrual needs; confirm that the payroll processing schedule aligns with the close timeline; and collect information on any known unusual transactions.